Answering a study's most important questions precisely, with minimal bias and in a feasible way, is what a protocol's description of its statistical tests and analysis plans should demonstrate. For many of the required elements, writers are pointed to two references: the International Conference on Harmonisation's E9 guidance "Statistical Principles for Clinical Trials", and the CONSORT statement on improving how randomized controlled trials are reported. These directions open Section 9, "Statistical Considerations", in the NIH/FDA template bundled with Anthropic's clinical-trial-protocol skill.